**Worked example: pricing one job across three Fable models**

A team runs a daily job on the Claude API that uses 10 million uncached input tokens, reads 100 million tokens from the cache, and generates 2 million output tokens. Prices are per million tokens (MTok), and cache read rates differ by model.

| Model | Input | Output | Cache read |
|---|---|---|---|
| Claude Fable 5 (`claude-fable-5`) | $10 | $50 | $1 |
| Claude Fable 5.1 (`claude-fable-5-1`) | $10 | $50 | $0.25 |
| Claude Fable 5.2 (`claude-fable-5-2`) | $8 | $40 | $0.20 |

Leaving cache writes aside, the totals are:

- Claude Fable 5: $100 + $100 + $100 = $300
- Claude Fable 5.1: $100 + $100 + $25 = $225
- Claude Fable 5.2: $80 + $80 + $20 = $180

The gap between the first two comes entirely from cache reads, which cost a quarter as much on Claude Fable 5.1. Claude Mythos 5 (`claude-mythos-5`) is priced like Claude Fable 5. On both Claude Fable 5.1 and Claude Fable 5.2 the cache read rate is 0.025x the input price.

Using the same token counts in every row is sound because Claude Fable 5.2 shares its tokenizer with Claude Fable 5.1, which shares it with Claude Fable 5.

To add writes on Claude Fable 5.2, use $10/MTok for a 5-minute cache write and $16/MTok for a 1-hour write; the cache minimum is 512 tokens. Batch rates are $4 / $20 on Claude Fable 5.2 against $5 / $25 on Claude Fable 5.1. Both older Fable models are still served by ID, but `claude-fable-5-2` is preferred for new work.